**`kubernetes/server/chart/values.yaml` and `kubernetes/chart/values.yaml`**

These two files in the release archive of self-hosted Claude Managed Agents describe the Helm chart values through their comments. `kubernetes/server/chart/values.yaml` covers the server, whose chart applies the database schema and runs the servers. `kubernetes/chart/values.yaml` covers the sandboxes, whose chart runs the dispatcher and the sandbox pods. Read the matching file when you want to change a chart value on a Kubernetes deployment.